**Finding Claude Tag domain fields in Rust, Ruby, Java, PHP, C#, and Go**

Rust code that works with a Claude Tag domain entry reaches the request-selecting object as `request_match`, which the API calls `match`. In Ruby, the list of methods is `http_methods`, the API's `methods`. Java and PHP expose the edit lock as `readOnly`, matching `read_only`. C# and Go capitalize all four names: `Match`, `Methods`, `ReadOnly`, and `Action`, the last of which corresponds to `action`. These names apply to the Claude Tag API, which is in beta and available to Claude Enterprise organizations only.